Hannah administers a shared Linux host that runs Claude Code cloud sessions for a data team. Her personal settings in `~/.claude` keep showing up in those sessions, and she wants them to start from a team folder instead.

The self-hosted runner (public beta, Team and Enterprise plans) captures one directory into its startup snapshot and seeds it into each session's `CLAUDE_CONFIG_DIR`. The environment-only setting `SELF_HOSTED_RUNNER_HOST_CONFIG_DIR` names that directory and defaults to `~/.claude`:

```bash
export SELF_HOSTED_RUNNER_HOST_CONFIG_DIR=/opt/team-claude-config
```

Edits to the folder apply only after a runner restart. Setting the variable also moves where the runner reads `.claude.json` for MCP seeding, and that lookup relocates even when the value is the default `~/.claude`. If Hannah wants nothing seeded at all, she points the variable at an empty directory, which disables seeding entirely.